**Q: We rebranded our website and icon. Do I have to email Anthropic to update our published Claude directory listing?**

No email is needed for those. Go to the dashboard at claude.ai/directory/manage, open the submission detail page for your remote MCP server, and edit the fields yourself.

The listing metadata you can change there is the tagline, description, categories, tool and prompt names, documentation and privacy policy links, support contact, and icon. Company details, meaning the company name and website, are editable on the same page. After saving, submit the edits for review; they stay pending until a reviewer approves them. Editing requires the same access as submitting to the directory, and the dashboard shows only your own organization's submissions.